Inline delivery through the Messages API is the way to send Claude a PDF that qualifies for HIPAA eligibility. Inline means the file's contents sit in the request itself, for example as base64 data in a `document` content block (Python SDK shape, where `pdf_data` is the encoded string):

```python
{
    "type": "document",
    "source": {
        "type": "base64",
        "media_type": "application/pdf",
        "data": pdf_data,
    },
}
```

The Files API alternative, where the file is uploaded first and then referenced by `file_id`, falls outside HIPAA eligibility for PDF support.